Enabling 30-day retention for a workspace is the workaround for an organization whose Legacy ZDR arrangement doesn't cover Claude Opus 5.6. Legacy ZDR is any zero data retention arrangement other than Enterprise Frontier Safeguards ZDR. Once the setting is on, the organization calls `claude-opus-5-6` from that workspace. The setting covers the entire workspace. A workload that needs Legacy ZDR therefore belongs in another workspace, and it must run there on a model that doesn't require retention.